**Q: I lead an engineering team and would love per-developer Claude Code numbers, like commits and PRs. Can I get those programmatically?**

Yes, if your organization is on a Claude Enterprise plan and you hold an API key with the `read:analytics` scope. Call `GET /v1/organizations/analytics/users` and read `claude_code_metrics.core_metrics` on each user's row.

There, `commit_count` is commits made via Claude Code and `pull_request_count` is pull requests created via Claude Code. Lines of code appear as `lines_of_code.added_count` and `lines_of_code.removed_count`. The object also has `distinct_session_count` for distinct Claude Code sessions and `artifacts_created_count` for artifacts created in those sessions. To rank users by commits, sort on that metric:

```
GET /v1/organizations/analytics/users?date=2026-09-01&order_by=claude_code_metrics.core_metrics.commit_count
```